The `/build-zoom-meeting-app` skill, part of the partner-built Zoom plugin for Claude, covers five areas of building or embedding a Zoom meeting flow:

1. Meeting SDK selection and platform routing
2. Join/auth implementation planning
3. Meeting creation plus join flow design
4. Web versus native platform considerations
5. Meeting SDK versus Video SDK boundary decisions

The skill is intended for embedded meeting experiences and meeting lifecycle implementation, and it lives in the GitHub repository anthropics/knowledge-work-plugins.